**From running containers to a release number**

A Linux host runs a Claude Enterprise MCP tunnel under Docker Compose, and nobody wrote down the release. Image digests settle the question, since every release of the tunnel stack is published with the `sha256` digest of each image. Collect the digests that the deployment uses, then go through the published releases until they match. The place to collect them from is the deployment directory's `.env` file.